`8635ae1a-3e5d-44e8-a4ed-e0f614466f87` is the client ID of `anthropic-cmek-client-us`, the multitenant application through which Anthropic reaches your Azure Key Vault key under Claude's customer-managed encryption keys (CMEK). The application requests no Microsoft Graph permissions. Its access comes from the role that you assign, which allows reading the key's metadata and using the key to wrap and unwrap other keys. Use this ID and name only, and never values that arrive by email or chat.